Long coding tasks checked by programs showed a large benefit from consultation in Anthropic's runs of August 7, 2026: Claude Sonnet 5 at low effort gained 23 points when it had an advisor model, compared with working by itself. The result came from a client-side advisor loop, not from Claude Platform's advisor tool, although the accounting was identical. The 113 tasks, which cover long-horizon engineering work in five languages, form DeepSWE, a benchmark that Datacurve published in 2026.